The assistant-ui × Claude Managed Agents quickstart (anthropics/claude-quickstarts) documents four npm commands:

```
npm run dev
npm run typecheck
npm run lint
npm test
```

`npm run dev` serves the app on http://localhost:3000 and binds localhost only. `npm run typecheck` runs `tsc --noEmit`. `npm run lint` runs eslint, which ignores the copy-in `components/` on purpose. `npm test` runs the golden-turn test for the reducer, the code that maps session events to messages, and should be run whenever that event mapping changes.